**Question:** In code review I suggested deleting our `402` and `403` branches, since a nightly job already confirms that each Claude customer is linked. A colleague objected. Who's right?

**Answer:** Your colleague is. In Claude Platform OAuth linked billing (beta), `GET /v1/user_profiles/{id}` returning a `connection_status.type` of `connected` tells you that a connection to your app is active. It makes no promise that a given request will bill the customer.

Keep those branches on every request that bills a customer: handle the `403` codes and the two `402` billing errors. The nightly status check can stay, but it doesn't replace per-request error handling.